# Reference: Claude Code configurations and BAA coverage

Claude Code's status under Anthropic's Business Associate Agreement (BAA) depends on the access route and the retention setting. An Eligible Service is a configuration covered by the signed BAA. Covered Models, such as Claude Fable 5, require 30-day data retention. ZDR stands for zero data retention, and "HIPAA configuration" means the configuration applied to both Claude Code (local mode) and Cowork (local mode) on a HIPAA-ready Enterprise plan.

| Access route | Retention | Eligible Service? | Covered Models? |
|---|---|---|---|
| Claude Enterprise (terminal, Code tab of Claude Desktop) | Standard, with HIPAA configuration | Yes | Yes |
| Claude Enterprise | Standard, without HIPAA configuration | No | Yes |
| Claude Enterprise | ZDR (qualified accounts only) | Yes | No |
| First-party (1P) API organization | ZDR | Yes | No |
| 1P API organization | Standard | No | Yes |
| Third-party API (Google Vertex only) | Standard | No | Yes |

**Notes**

- Only the first row offers both coverage and Covered Models. With the HIPAA configuration applied, Anthropic keeps requests under standard retention, and Cowork in Claude Desktop becomes an Eligible Service as well.
- The two ZDR rows have one exception: Claude Code with ZDR can use Covered Models where Anthropic has expressly authorized this for the organization.
- Standard retention on Enterprise without the HIPAA configuration, or on a 1P API organization, leaves Claude Code uncovered. Protected health information (PHI) must not be submitted there.
- The Google Vertex row is uncovered because Anthropic's BAA does not extend to services bought through a third-party cloud provider. Coverage questions for such platforms belong with the cloud provider and the Anthropic account team.